**Q: I opened the same Claude Code session in two terminals to work in parallel. Today I resumed it and some messages are gone. What happened?**

Both terminals were writing to a single transcript, the file where Claude Code stores a session's conversation. When the same session is resumed in two terminals at once, or in two simultaneous `claude -p` (non-interactive) runs, the messages from one of them can be missing when you resume that session later.

To keep both conversations next time, add `--fork-session` to each `claude` command, not just one of them:

```bash
claude --resume <session-id> --fork-session
```

Each fork is a copy of the conversation with its own session ID, and each appears as a separate row in the session picker.